# How routes work in an MCP tunnel on Docker Compose

An MCP tunnel in Claude Enterprise lets you add your MCP servers as connectors through a tunnel stack that you deploy yourself. On Docker Compose, that stack includes a proxy (`mcp-proxy`) and a tunnel client (`tunnel-client`). A route pairs a name with the internal address of one server, and the stack needs at least one of them.

A route name consists of lowercase letters, digits, and hyphens. The internal URL takes the form `scheme://host:port` and carries no path. When the scheme is `https://`, the proxy settings must also contain `include_system_cas` or a mounted `ca_file`.

Only two kinds of server belong behind a route. The first is an MCP server that requires OAuth. The second is that server's authorization server, if sign-in needs it. The authorization server gets its own route when it sits inside your network, or when its source-IP allowlist blocks Anthropic.

Every route is declared in two files. The proxy config, `config/mcp-proxy.yaml`, maps the name to its URL and limits the addresses that the proxy may reach:

```yaml
routes:
  docs: http://docs-mcp.example.corp:8080
  search: http://10.0.12.7:9000
upstream:
  allowed_ips:
    - 10.0.0.0/8
```

The client config, `config/tunnel-client.yaml`, repeats the names only:

```yaml
servers:
  - name: docs
  - name: search
```

The `upstream.allowed_ips` list is a defense against server-side request forgery. Set it to the narrowest ranges that still cover the servers you route to. If you later deploy another install of the same tunnel, give it the same routes as the existing one.